**Decision guide: difficult notes in clinical-note-extract**

Clinical notes are often long, incomplete or inconsistent. Step 2 (Extract) of the clinical-note-extract skill, from Anthropic's anthropics/healthcare GitHub repository, gives Claude a set response for each of these situations. A candidate span below means note text that answers one of the variables in the extraction schema.

**Is the note too long to hold reliably?** The normal approach is to read the whole note once, treating headers such as HPI, PMH, Medications and Assessment/Plan as hints for `location`. For a very long note, state the problem in the output `flags` and work through it section by section. Silently processing only part of a note is never allowed.

**Is there no candidate for a variable?** Emit a null marked as unmentioned:

```json
{"name": "...", "value": null, "null_reason": "not_mentioned"}
```

**Is there text, but unreadable, redacted or ambiguous?** Keep that text and leave the value null:

```json
{"name": "...", "value": null, "span": "<the unclear text>", "null_reason": "mentioned_unclear"}
```

**Do several candidates disagree?** Two different FEV1 values (a lung function measurement) in the same note are an example. Look first at the schema's `description` for the field. If it picks one, as a description saying "post-bronchodilator" would, emit that one. If it does not settle the matter, emit the most recent or most specific candidate and add a `flag` that records the conflict and includes both spans.